Desktop extensions for Claude Desktop support three kinds of MCP (Model Context Protocol) servers: Node.js, Python and binary. A desktop extension is a package that installs a local MCP server in a single click. Claude Desktop includes a built-in Node.js environment, which means that installing Node.js isn't required.